**`syncClaudeAiPlugins` in Claude Code**

`syncClaudeAiPlugins` is a Claude Code setting that controls plugin sync, the process that brings plugins from a user's Claude account into Claude Code. Setting it to `false` in Claude Code settings stops plugins from syncing. The sync it governs is one-way: it reads from the Claude account and never changes anything in that account.